Kwame's admin page crashes on one row. The front-end code trims and capitalizes the friendly label of each Anthropic-assigned route for the team's MCP (Model Context Protocol) servers, and for this row there is no text to trim.

The value he is reading is `display_name` on the `BetaTunnel` object, which the Claude API's Tunnels API uses to represent an MCP tunnel and returns from `POST /v1/tunnels`. The field holds the tunnel's human-readable name, 1 to 255 characters long, and it is null if the name is unset or withheld. A null therefore doesn't prove that nobody named the tunnel.

Kwame should check for null and fall back to showing `id`, the unique identifier prefixed with `tnl_`, or `domain`, the assigned hostname. The Tunnels API is in research preview, requires the `anthropic-beta: mcp-tunnels-2026-06-22` header, and may change without a deprecation period.